# Two backoff helpers for the Zoom REST API, compared

Exponential backoff, retrying with a wait that lengthens each time, is the remedy that the Zoom plugin for Claude (partner-built, in Anthropic's knowledge-work-plugins repository) gives in its common-errors reference for HTTP 429. That response is shown with Zoom code 200 and the message "You have reached the maximum per-second rate limit for this API." The reference offers two JavaScript helpers that apply the idea differently.

| | `apiCallWithBackoff(url, options, maxRetries = 3)` | `retryWithBackoff(fn, maxRetries = 3, baseDelay = 1000)` |
|---|---|---|
| What it runs | `fetch(url, options)` | the function `fn` |
| What it retries | 429 responses | errors with status 429 or 500 and above |
| Wait | `Retry-After` seconds, otherwise `Math.pow(2, attempt)` seconds | `baseDelay * Math.pow(2, attempt - 1)` ms plus up to 1000 ms of jitter |
| When attempts end | throws "Max retries exceeded" | rethrows the error from the final attempt |

The first helper reads the server's header before computing anything itself, then sleeps:

```javascript
const retryAfter = response.headers.get('Retry-After') || Math.pow(2, attempt);
await sleep(retryAfter * 1000);
```

The second decides retryability from the caught error, rethrows anything non-retryable at once, and adds jitter, a random extra delay:

```javascript
const isRetryable = error.status >= 500 || error.status === 429;

if (!isRetryable || attempt === maxRetries) {
  throw error;
}

const delay = baseDelay * Math.pow(2, attempt - 1);
const jitter = Math.random() * 1000;  // Add randomness
```

After a first failed attempt, `apiCallWithBackoff` without a `Retry-After` header waits 2 seconds, whereas `retryWithBackoff` with its defaults waits 1000 ms plus jitter.